After adding a customer tag to every Amazon Bedrock call, a team building a contract-drafting tool sees `400` errors from one older route. That route still calls Claude Opus 4.1, and the other routes run normally.

The tag is a user profile ID, sent as `user_profile_id` in the request body to attribute a request to an end customer. On Amazon Bedrock, every model accepts it except Claude Opus 4.1, where a request carrying the ID can fail with a `400`. The fix is to leave the ID out whenever the request targets that model.

The team's overnight work needs the same treatment: the ID must also stay out of batch inference jobs on Amazon Bedrock. Both omissions have a cost. Requests without the ID aren't attributed to an end customer, so that traffic goes unattributed.